**`read_console` and `read_network` mirror your automation**

`read_console` and `read_network` give Claude a tab's console and network entries in the browser use tool (`browser_toolset_20260801`). Because your application runs these calls, both depend on the browser automation underneath. They report only the entries that the automation is able to capture, and their record of a tab starts when the automation attached to it. Earlier activity in that tab isn't included.